Staying in the project directory keeps `.claude/hillclimb/<flow>/` resolvable when a Claude app eval report is built, since that path is relative to the project. The builder scripts are relative to the Claude API skill instead, so their base directory is written out:

```bash
R="<base directory>/shared/evals/report"; B="$R/build-report.mjs"; [ -f "$B" ] || B="$R/build-report-lite.mjs"; node "$B" .claude/hillclimb/<flow>/
```

Use `bun` if that is the runtime on PATH. The command prefers the full viewer, `build-report.mjs`, and falls back to `build-report-lite.mjs` when the file is missing.